Lena, a platform engineer at an online bookstore, wrote a script that reads the full configuration of her organization's Claude span export, edits one value, and sends everything back so that nothing gets wiped.

The beta Update a Telemetry Destination endpoint of the Claude API makes that round trip unnecessary. A telemetry destination is the OTLP/HTTP endpoint and settings that receive an organization's spans, and `POST /v1/organizations/telemetry_destinations/{destination_id}` is a partial update. The body parameters are `display_name`, `endpoint_url`, `headers`, `state`, `traces` and `workspaces`. At least one must be present, and any field Lena leaves out keeps its stored value.

There is one exception. When an update changes the endpoint's hostname or port, the registered headers are removed even though `headers` was omitted. A rename needs only this body:

```json
{"display_name": "Bookstore tracing"}
```